**Four mistaken beliefs about prompt cache lifetimes on the Claude API**

A prompt cache entry stores a request prefix for reuse. Its TTL, or time to live, is 5 minutes by default and 1 hour with `"ttl": "1h"` in `cache_control`. These four assumptions lead to the wrong setting.

**"The countdown begins when the response ends."** It begins when the request that writes or reads the entry starts. Time spent generating uses up the TTL. After a generation of 4 minutes, the next request has about 1 minute to start before a 5-minute entry is gone.

**"A long session needs the long TTL."** Session length is the wrong measure. The right one is the start-to-start gap: how far apart requests with the same prefix begin. A session that lasts all afternoon can have gaps of only seconds.

**"The 1-hour TTL is harmless insurance."** It carries a doubled write price. With continuous traffic, or an agent loop whose turns generate in well under 5 minutes, requests start less than 5 minutes apart and each one refreshes the entry. The 5-minute cache then stays warm indefinitely and is strictly cheaper, so the longer TTL adds cost and nothing else.

**"Infrequent jobs just need the longest TTL."** A job whose requests begin more than an hour apart gets no direct help from either TTL. A twice-daily run, for example, finds even a 1-hour entry expired. Two options remain: re-warm (pre-warm) the cache on a schedule, or accept the cold miss and process the prefix without a cache hit.